# FAQ: the "Teach auto mode about your environment?" dialog in Claude Code

**Why am I seeing this dialog?**
Auto mode's classifier has blocked several actions, and you have no `autoMode.environment` entries, which are the descriptions of the repos, buckets, and domains it should trust. Claude Code shows the dialog at the end of a turn and offers to run `/auto-mode-setup`, the command that drafts those entries.

**Can I stop the dialog and still run the command later?**
Yes. Choosing **Don't show again** ends the offer and leaves `/auto-mode-setup` available.

**How do I disable the command as well?**
Add a `skillOverrides` entry to `~/.claude/settings.json`. It turns off both the command and the offer:

```json
{
  "skillOverrides": {
    "auto-mode-setup": "off"
  }
}
```

**I set `disableBundledSkills`. Why is the command still there?**
That setting covers bundled skills, and `/auto-mode-setup` is a built-in command. The `skillOverrides` entry above applies to it anyway, but `disableBundledSkills` does not.

**I want the command, but I get `Unknown command: /auto-mode-setup`. What should I check?**
There are three causes to rule out. In the first session after an install or upgrade, start a new session. If that fails, run `claude --version` and update when the number is below your minimum: v2.1.228 for Pro, Max, Ultra, and Team plans (v2.1.233 on native Windows), or v2.1.283 for Enterprise plans and Claude Console API keys. Finally, versions before v2.1.304 omit the command in sessions where feature-flag fetching is off, which concerns telemetry-off, third-party provider, and Claude apps gateway setups. Updating to v2.1.304 or later fixes that.